**Q: I revoked my compromised Claude API key and made a new one, but I'm still seeing API activity I don't recognize. What now?**

Contact Anthropic's Support team. That is the recommended step when suspicious API activity continues after you have revoked a compromised Claude API key. The self-service part happens in the Claude Console, on the API keys page at platform.claude.com/settings/keys: you select "Delete API key" from the three-dot menu next to the suspect key, then generate a replacement with "Create key" and store it securely, outside version control. You've already revoked and replaced the key, so Support is the next stop. You can also reach out to the Support team if you have other concerns.